Up to 50 events, each either a `user.message` or a `user.define_outcome`, can accompany the request that creates a Claude Managed Agents (beta) session. The session, meaning the agent instance in its environment, handles them in the order they were listed. Any type outside those two is refused. The field that carries this list is `initial_events`, and a create request may leave it out.